**I added `agent.thinking` to `event_deltas[]` expecting the reasoning to stream in fragments, and all I got was a start signal. Bug?**

That is the intended behavior. On the Claude API's beta Stream Session Thread Events endpoint (`GET /v1/sessions/{session_id}/threads/{thread_id}/stream`), the `agent.thinking` preview is start-only. It tells you that the agent has begun extended thinking, and the `agent.thinking` event itself concludes the preview. Of the two values that `event_deltas[]` allows, `agent.message` is the one that streams `content_delta` fragments.

A "thinking" indicator fits this signal well: show it at the start and hide it when the `agent.thinking` event arrives. Hide it on `span.model_request_end` too, since a model request that ends early through an error or interrupt produces no final event.